Two models power a language-learning app on Amazon Bedrock: Claude Opus 5.6 writes the grammar explanations and another Claude model runs the practice conversations. AWS has just told the team that zero data retention is on for Claude Opus 5.6, and a developer proposes deleting the storage task from the safeguards project altogether.

Only part of that task can go. Enterprise Frontier Safeguards (EFS), in beta on Amazon Bedrock, is normally live only after the organization connects its own Amazon S3 bucket. With AWS's confirmation of zero data retention for Claude Opus 5.6, that model needs no bucket.

The confirmation says nothing about the conversation model. The team should not assume that the exception carries over, and should ask AWS before using that model, or any other, without a bucket.